Sharing a design with another person can be done by exporting it as a PNG, a JPG or a PDF. Either a whole page or a single component can be exported in these formats. The export option is a feature of Subframe, a UI design tool that is listed as a plugin in the Claude marketplace.